Making a PDF expire 24 hours after it reaches the Claude Files API takes one extra property on the C# upload call. That property does not guarantee deletion, so the File expiration part of `https://platform.claude.com/docs/en/build-with-claude/files.md` is required reading before data handling depends on it. With Anthropic C# SDK 12.41.0 or later and no beta header, 24 hours is written as 86400 and assigned to `ExpiresInSeconds`.

```csharp
AnthropicClient client = new();

FileMetadata temporary = await client.Files.Upload(new FileUploadParams
{
    File = new BinaryContent
    {
        Stream = File.OpenRead("doc.pdf"),
        FileName = "doc.pdf",
        ContentType = new("application/pdf"),
    },
    ExpiresInSeconds = 86400,
});
Console.WriteLine($"{temporary.ID} {temporary.ExpiresAt}");
```